A developer using the Claude API may have a document so large that one prompt cannot hold it, yet still want Claude to answer questions about it. The way around this is to cut the document into smaller pieces, called chunks, and to place just the most relevant ones in the prompt for each question. This technique is named Retrieval Augmented Generation, usually shortened to RAG.